A freelance consultant, Tomasz, has to estimate how long it would take to connect a client's intranet to Zoom's shared canvases. His first question is simply how much there is to cover.

According to the Whiteboard reference in the Zoom plugin, a partner-built Claude plugin in Anthropic's knowledge-work-plugins repository, the Zoom Whiteboard API has 32 endpoint operations spread over 21 path templates. Every path sits under one base URL:

```
https://api.zoom.us/v2
```

The operations are grouped into 8 tags, the categories under which the reference lists them. Project holds 12 operations, Document 5 and Collaborator 4. Archiving and Export have 3 each, File and Import have 2 each, and Settings has 1. Those counts add up to the full 32, which lets Tomasz break his estimate into eight groups of known size.